Claude Code v2.1.265 had a regression involving the message `Not signed in to the Cloud gateway — run /login.` The error normally means administrator policy requires the Claude apps gateway, but on that version it also appeared in some LLM-gateway and proxy configurations with no such requirement on the machine. Affected setups authenticated with an API key, `apiKeyHelper`, or custom headers. Updating to v2.1.266 or later resolves it, and the configuration can stay as it is.